Volunteer coordinators at a food bank network get Claude through a Claude Enterprise (claude.ai) organization, and one developer keeps their access current by working from emailed requests. She would rather have the network's scheduling system do it.

The Admin API's user management endpoints are built for that. From code, a Claude Enterprise organization can list members and look them up by email address, change a member's role, remove members, send and withdraw invites, manage groups and their membership, and read custom roles. Signing a member out everywhere without removing them is also possible, in beta. Custom roles are read-only. The calls need an Enterprise Admin API key with the matching scope.

The food bank's partner, which runs a Claude Console (Claude Platform) organization, could reuse only part of her work. Of these resources, Console organizations share just the member and invite endpoints; groups and custom roles exist only for Claude Enterprise.